The lead of a team that maintains a warehouse inventory application suspects that the code has collected homemade fixes over the years. Several past developers wrote their own solutions to problems, and she wonders how many of those problems the Vaadin framework could already handle with a built-in call.

A skill in the Vaadin plugin, found in the Claude marketplace, addresses this question. It reviews code for workarounds in places where Vaadin already has an API. A workaround here is custom code written to get a result indirectly, and an API is the programming interface that the framework offers. The review looks for spots where the first exists although the second is available. She can apply it to the inventory code to find such places. The same plugin also offers Java API lookups and current Vaadin documentation lookups.